**Q: Our Google Cloud org limits which identity issuers our pools can trust. Anything to do before setting up Claude Tag?**

Yes. If an organization policy restricts which issuers your workload identity pools may trust, allow Claude Tag's issuer first:

```text
https://identity.anthropic.com/agents
```

A Claude Tag Google Cloud identity connection has Claude exchange a short-lived identity token at your workload identity pool, and those tokens come from this issuer. It's the same URL you enter as the issuer URL of the pool's OpenID Connect provider. Get it allowed in the organization policy before you create the pool and provider and connect the identity. If your organization has no such issuer restriction, this step doesn't apply.